**Code review: returning MCP tool results to Claude**

A developer submitted this tool-handling step for a Python Model Context Protocol (MCP) client that uses the Python MCP SDK 2.4.0 or higher and the Messages API. Here `tool_result_content` is a helper that turns MCP content blocks into Messages API blocks.

```python
for tool_use in (c for c in response.content if c.type == "tool_use"):
    result = await self.client.call_tool(tool_use.name, tool_use.input)
    self.messages.append({"role": "user", "content": [
        {"type": "tool_result", "tool_use_id": tool_use.id,
         "content": tool_result_content(result)}
    ]})
```

The review compares it with `process_query` in the example client from the MCP docs (2026-07-28 version), which keeps looping while Claude requests tools.

1. **The assistant turn is missing.** Append `{"role": "assistant", "content": response.content}` unchanged, thinking blocks and all, ahead of the results.
2. **Results are split over several messages.** Gather them in a `tool_results` list and, after the last call, append `{"role": "user", "content": tool_results}` once. The Messages API refuses a conversation whose `tool_use` blocks and answers do not line up.
3. **Tool failures are hidden.** When the tool itself fails, `call_tool` returns normally with `is_error` set. Add `"is_error": bool(result.is_error)` to the block.
4. **`MCPError` is not caught.** The SDK raises it when a call never goes through, such as on a server rejection or a closed connection. Catch it, add a `tool_result` with `"content": f"Tool call {tool_use.name} failed: {error}"` and `"is_error": True`, and `continue` with the next call. Every `tool_use` still needs a matching result.

With items 3 and 4 fixed, both kinds of failure reach Claude, giving it the chance to correct itself and retry.